**Decision guide: which thinking configuration to send from C#**

Thinking is reasoning that Claude does before it answers. The Anthropic C# SDK configures it through the `Thinking` property of `MessageCreateParams`, and the right value depends on the model. Adaptive thinking, `ThinkingConfigAdaptive`, lets Claude judge when to think and how much. A fixed budget, `new ThinkingConfigEnabled { BudgetTokens = N }`, is the older mechanism.

*Is the model Claude Opus 5.6, Claude Sonnet 5.6 or Claude Opus 5.5?* Thinking cannot be turned off. Leave `Thinking` unset or send `ThinkingConfigAdaptive`, since the two are equivalent. Both `ThinkingConfigDisabled` and a budget produce a 400, and no effort level makes the disabled setting acceptable.

*Is it another member of the recent families?* Adaptive is the recommended mode across Fable / Mythos 5/5.1/5.2, Opus 4.6+ and Sonnet 4.6+. A fixed budget has been removed on Fable / Mythos 5/5.1/5.2, Opus 4.7+ and Sonnet 5+, where sending one is answered with a 400.

*Is it Opus 4.6 or Sonnet 4.6?* Choose adaptive here as well. The budget form is deprecated on these two models.

*Is it a model from before 4.6?* Use the budget. The number has a floor of 1024 and must stay below `MaxTokens`:

```csharp
MaxTokens = 16000,
Thinking = new ThinkingConfigEnabled { BudgetTokens = 4096 },
```

| Model | What to send |
|---|---|
| Opus 5.6, Sonnet 5.6, Opus 5.5 | nothing, or adaptive |
| Other Opus 4.6+ and Sonnet 4.6+, Fable / Mythos 5/5.1/5.2 | adaptive |
| Before 4.6 | `ThinkingConfigEnabled` with a budget |